**Q: I maintain a context estimator for an agent. On a Claude model that strips old thinking, what can I subtract when a new user message follows a finished tool call?**

Subtract only the previous thinking tokens. On models where the Claude API strips previous thinking blocks (Opus models before Claude Opus 4.5, Sonnet models before Claude Sonnet 4.6, and Haiku models through Claude Haiku 4.5), the thinking from the completed tool use cycle stops counting toward the context window at the new user turn.

Everything else stays in your total: tool definitions, user messages, text responses, the tool use block and the tool result. Also allow for the new thinking block that Claude generates in the current `assistant` turn, because it counts too.